**Q: Mutual NDA clause, 2-year duration. Does the Small Business plugin's contract-review skill want that flagged?**

It does not. In Anthropic's Small Business plugin, the contract-review gotchas file treats a standard mutual NDA (non-disclosure agreement) confidentiality clause with a 2-year duration as market-norm, so the skill should skip it. The file's example of a bad response reads:

```
Claude: "🔴 Red flag: Confidentiality clause imposes obligations on both parties."
```

Its example of a good response is simply `Claude: [skips; does not flag]`. According to the file, marking a standard mutual NDA as a red flag destroys the signal-to-noise ratio of the review, burying the warnings about non-standard terms among warnings about ordinary ones.